**Q: I'm starting on my first Claude API project. What official tools does Anthropic actually offer, and how do they differ?**

Anthropic provides four kinds of official tooling for building with the Claude API. The first is the `ant` CLI, a command-line tool for shell scripting and interactive use. The second is the set of client SDKs, which are general-purpose clients for the Messages API in Python, TypeScript, C#, Go, Java, PHP, Ruby, and Rust (in beta). The third is the `anthropics/anthropic` Terraform provider, which manages Claude Platform resources such as workspaces and agents as code. The fourth is libraries and integrations: packages and compatibility layers that expose Claude inside another framework's API surface instead of giving you the Messages API directly.